A developer writing an emergency stop script for a game studio's asset-cleanup agent has searched the SDK's agent methods for a way to halt the agent. He tried the `ant` CLI as well and found nothing there either.

He hasn't missed anything. For a self-hosted Claude Managed Agents server, neither the SDK nor the `ant` CLI offers a method to pause an agent. Pausing, which interrupts running sessions and refuses new work, is done with a plain HTTP request, and so is unpausing. His script can call `curl` directly:

```bash
curl "$ANTHROPIC_BASE_URL/v1/agents/agent_local_011CYm1BLqPXpQRk5khsSXrs/pause" \
  -sS \
  --fail-with-body \
  -X POST \
  -H "x-api-key: $ANTHROPIC_API_KEY" \
  -H "anthropic-version: 2026-10-21" \
  -H "anthropic-beta: managed-agents-2026-04-01"
```

He swaps in his own agent's ID, and `ANTHROPIC_BASE_URL` points at his server.